An audiobook publisher's proofing agent splits a manuscript among duplicates of itself and also calls a separate pronunciation agent. For one rush job, the developer changes the agent's configuration for that session only, then wonders which helpers will notice.

In Claude Managed Agents (beta), the entry `{"type": "self"}` in a `predefined_agents` list names the agent itself, so copies of it can take on work:

```json
{
  "multiagent": {
    "type": "multiagent_20261001",
    "subagents": {
      "type": "enabled",
      "predefined_agents": [{ "type": "self" }, "agent_01J8XkN5uT3vHpLqRfWdY2"]
    }
  }
}
```

Agent configuration overrides supplied when a session is created reach the agent that the session runs and its `self` copies. Entries referenced by ID are unaffected. For the rush job, every proofing copy follows the override, and the pronunciation agent runs with its own configuration. Amazon Bedrock doesn't support the `multiagent_20261001` type.